The search scenario in Canopy's `BUILD_PLAN.md` (scenario 5, in the archived anthropics/riv2025-long-horizon-coding-agent-demo repository) tests three ways to find issues in the Canopy project management app. Cmd+K opens a global search that must match a partial issue summary. The Backlog has a quick filter. An advanced filter accepts written queries, for example:

```
priority = High AND labels = "urgent"
```

The tester saves that query as a named filter, "High Priority Urgent", and must be able to reach it again from the sidebar or a dropdown.